**Stating a prohibition or a requirement to a Claude Code hook**

Suppose you want Claude Code to refuse Bash commands that read `.env` files, or to insist that every unit test passes. The first wish is a block-or-allow rule and the second is a condition that has to be true, and either can be written as plain text. That text goes in the `prompt` field of a prompt hook, which has an LLM evaluate it, or of an agent hook, an experimental type that spawns a subagent with tool access.

```json
{
  "type": "agent",
  "prompt": "All unit tests pass"
}
```